**Designing a wrapper around Claude message threads. Where should the fallback option live: on the thread object or on each call?**

Split it in two. Whether a thread uses server-side fallback belongs on the thread object, because you make that decision at creation: `fallbacks` must appear on every request of the thread or on none of them. The value of `fallbacks` can be a per-call argument, since it's allowed to differ from one request to the next. In practice, a wrapper that created the thread with `fallbacks` should refuse to send a continue request without the parameter, and the reverse. Message threads are in beta (header `message-threads-2026-08-12`), and server-side fallback is available with them on the Claude API.